**Q: Cached reads on Claude Sonnet 5.5 seem to cost half what they used to. Billing glitch? And did writes get cheaper too?**

It was a real price cut, and it covered reads only. On October 7, 2026, Anthropic lowered the price of prompt cache reads on Claude Sonnet 5.5 from $0.20 USD to $0.10 USD per million tokens. Relative to the base input price, the multiplier went from 0.1x to 0.05x. Cache writes and all other prices were unchanged.

The price of a cache read differs by model, so neither $0.10 nor 0.05x is a platform-wide figure. If you estimate costs for several models, use these numbers for Claude Sonnet 5.5 and look up each other model's cache read price separately.